**What a supplier receives in a plant's request for quote**

Everything a supplier is meant to see sits between `=== SUPPLIER RFQ PACKAGE — SENDABLE ===` and `=== END ===` in the reply, whether or not it is also stored as a file. Inside are a cover request, revision-verified technical documents, quantities with the demand picture, the buyer's first article date and production schedule, quality clauses, commercial terms, and a response schedule with its mandated bid format. The plant's template is used rather than the house style, as this is a controlled document. The supplier-quote-request skill in the Claude for Manufacturing plugin produces it.